**How an agent knows a repo's skills from the start of a session**

An agent's system prompt can already list the name, description and sandbox path of each skill in a GitHub repository as soon as the session begins. Claude Managed Agents (beta `managed-agents-2026-04-01`) puts those entries there by scanning the mounted repository's root `.claude/skills/` directory at session start. The environment must be Anthropic-hosted, with type `anthropic_cloud`. A self-hosted sandbox is out of scope because it does not clone GitHub repositories. This scan-and-inject step is repository skill discovery.